Keeping a Claude API key out of Java code is straightforward, because the Anthropic Java SDK can find credentials by itself. A developer working locally sets `ANTHROPIC_API_KEY`, sets `ANTHROPIC_AUTH_TOKEN`, or relies on an `ant auth login` profile, and then builds the client with no arguments. This beats hardcoding a key, and it is the SDK's default. The call is `AnthropicOkHttpClient.fromEnv()`, used with two imports:

```java
import com.anthropic.client.AnthropicClient;
import com.anthropic.client.okhttp.AnthropicOkHttpClient;

AnthropicClient client = AnthropicOkHttpClient.fromEnv();
```